In a study app, a student can highlight part of Claude's sourced answer and ask a follow-up. The app copies the highlighted block, source references included, into the student's next turn. On Claude API version `2026-10-21`, those follow-ups come back as 400 errors.

The cause is the copied `citations` array. A Messages API request on `2026-10-21` fails when a `text` block in a `user` message carries a non-empty `citations` array, and this includes `text` blocks inside a `search_result` block. The app has to strip `citations` from those blocks before sending.

Two other uses keep working. Citations on `text` blocks in `assistant` messages, such as Claude's earlier replies sent back as history, are still accepted. So is this setting on documents and search results:

```json
"citations": {"enabled": true}
```